**8am MyCase: Legal Practice Data in Claude**

MyCase is legal practice management software made by 8am. The 8am MyCase plugin, listed in the Claude marketplace, connects that software to Claude. Its stated purpose is to let users look up and update matters, contacts, tasks, time and billing without leaving their AI workspace.

The plugin is meant for attorneys and staff, who make requests in plain language. One group of requests concerns casework. A user can ask Claude to look up a matter, summarize a case, check tasks and deadlines, review the calendar, or find and read case documents. A second group reaches the financial and client-facing records held in MyCase. Here a user can ask Claude to review time entries, invoices and trust balances, to read messages in the client portal, and to review leads.

Access follows the person who is asking. Each user signs in with their own MyCase account, and every request runs as that user, under the MyCase permissions that the user already has. The listing puts the consequence in one sentence: "Claude can see and change only what your MyCase user can."

This rule applies to both groups of requests. An attorney who asks for a case summary gets an answer drawn from what that attorney's MyCase user can see. A staff member who asks about invoices or trust balances is limited in the same way, to the records that their own MyCase permissions already cover.